**Paid Claude account showing as free**

A Claude Pro, Max, or Ultra account that shows as free despite a web purchase calls for two checks. First, the login may use a different email from the one that created the paid account, so try signing in with alternative addresses. Second, the payment method may have failed and the account been downgraded. Confirm the recent payment status in Settings > Billing, and update the payment method or billing details if needed.